**A message bus is fully decentralized, isn't it? Agents just publish and subscribe, so there's nothing central that can fail.**

That belief is mistaken, according to Anthropic's April 10, 2026 post "Multi-agent coordination patterns: Five approaches and when to use them." A message bus still has a router, and that router is a central component deciding where each event goes. Shared state, where agents coordinate by reading and writing a common persistent store, is the decentralized one of the two. The post therefore says that when eliminating single points of failure is a priority, shared state achieves it more completely than a message bus does.